Two private projects on gitlab.com hold the plugins that Noor, a data engineer, wants her colleagues to get in claude.ai. One sits under her company's top-level group, next to the repository that lists the plugins. The other belongs to a partner firm's group.

On a Team or Enterprise plan, organization sync accepts a private plugin source of type `url` or `git-subdir` when it's on the same GitLab host as the marketplace repository, the one with `.claude-plugin/marketplace.json`. On gitlab.com there is a second condition: the source must be under the same top-level group or user namespace as the marketplace repository.

Noor's first project qualifies and the partner's doesn't. The access token in her organization's GitLab configuration, a public beta feature, must also be able to read the marketplace project and the plugin source projects on that host.